A client for async tools in Claude Managed Agents (beta, header `managed-agents-2026-04-01`) has three prerequisites. The first is the latest version of the SDK. The second is a credential that the SDK can find, and a CLI sign-in is one example. The third is an agent environment. With these in place, a developer can write a program that runs a slow custom tool in the background and messages the agent while it runs.